**Item-level cost of goods sold and inventory valuation**

A report that needs cost of goods sold (COGS) per item, or a valuation of inventory, can get both from NetSuite when Claude runs the report-builder skill of Anthropic's Small Business plugin. Those figures come on top of the metric families the skill maps for QuickBooks, which NetSuite also covers through `ns_runReport` and `ns_runCustomSuiteQL`. According to the skill, which lives in the anthropics/knowledge-work-plugins repository on GitHub, this ledger is commonly found among the larger businesses in the segment.